**`supportsAllDrives` in Google Drive API v3**

`supportsAllDrives=true` is the parameter to pass when a Google Drive API v3 call works on a file in a shared drive. According to the google-drive-api skill's reference (google-drive plugin, anthropics/claude-tag-plugins), it belongs on the per-file calls that accept it: get, update, copy, delete and download. One per-file call is an exception, since `files.export` does not take the parameter.

```
supportsAllDrives=true
```